Tax-loss harvesting calls for realized losses to be as large as possible, and TRES Finance has a cost basis strategy for that: dispose of the most expensive lots before the cheaper ones. Its name is `MAX_LOSSES`. The opposite aim, making realized gains as large as possible, is met by selling the cheapest lots first, and that strategy is `MAX_GAINS`. Claude explains both this way when it follows the tres-cost-basis skill from the TRES Finance Claude Code plugin.